**Q: My federation rule already has `workspace:manage_tunnels`, so I figure I'm done. The MCP tunnel lives in a workspace that isn't our default one. Does that matter?**

It does, and the scope alone isn't enough. With programmatic access for MCP tunnels on Claude Platform (research preview), the Tunnels API authorizes against the workspace memberships of the service account behind your Workload Identity Federation rule.

For a tunnel in any workspace other than the organization's default, take two extra steps. Add the rule's service account to that workspace, then pass the workspace ID when you deploy the tunnel stack in your network. The setting depends on the deploy method: Helm takes it as `api.wif.workspaceId`, and Docker Compose takes it as `ANTHROPIC_WORKSPACE_ID`.